Diego's travel-booking server speaks the Model Context Protocol (MCP). To guess which clients can show interactive screens, he keeps a hand-written list of client names, and the list goes stale whenever a new client appears.

MCP extension negotiation replaces the list. Extensions are optional additions to the protocol, each with an identifier in the form `{vendor-prefix}/{extension-name}`. Clients and servers advertise their support in the `extensions` field within their respective capability declarations, keyed by that identifier. A server's capabilities that include the UI extension look like this:

```json
"capabilities": {
  "tools": {},
  "extensions": {
    "io.modelcontextprotocol/ui": {}
  }
}
```

The client declares an `extensions` field in its own capabilities in the same way, so Diego's server can check for the `io.modelcontextprotocol/ui` key there and drop the name matching. Extensions are always disabled by default and need explicit opt-in from the developer.